**I was sure that trimming or summarizing old turns is always the client's job with the Claude API. Has that changed?**

There is a server-side option called compaction, which is in beta. With compaction enabled, the Claude API summarizes the earlier part of the conversation automatically, on the server, when the input tokens reach the compaction trigger. That trigger is 150K tokens by default. You don't write the summarizer or pick the moment. Model support is limited to Fable / Mythos 5/5.1/5.2, Opus 4.6 and later, and Sonnet 4.6 and later. One job does stay with the client: the API returns a `compaction` block, and you must pass it back on subsequent requests by appending the whole `response.content` to the history instead of only the text.